# Runbook: shipping a fix after a deployment's run failed

**Situation.** A Claude Managed Agents deployment failed a run and the server paused it. The fix is a change to the agent's system prompt. The project is managed with `ant apply`, which syncs resource files through Anthropic's `ant` CLI and tracks IDs in `claude-lock.json`.

**Step 1: edit the agent's file.** Changes are made in the file and delivered by applying again. The agent receives a new version, and the deployment that references it is updated in the same run.

**Step 2: check the CLI version.**

```sh
ant --version
```

Below 2.18.0, upgrade before diagnosing anything. Some older versions took the `async_tools` field in a deployment's response for an edit and refused deployments that nobody had touched.

**Step 3: read the plan.**

```sh
ant apply --dry-run -v agents/summarizer.md deployments/nightly.md
```

The plan isn't limited to the two named files. It also covers everything `claude-lock.json` tracks, so it can create or change other resources.

**Step 4: expect a refusal.** From 2.18.0, `ant apply` refuses a deployment that was paused or unpaused since its last apply. A pause made by the server after a failed run counts.

**Step 5: verify, then force.** This apply needs `--force`. First confirm that nobody made other changes to the resources. Repeat that check every time, because an earlier one says nothing about today's state.

**Step 6: approve.** At a terminal, answer the (y)es / (n)o / (d)etails prompt. In a shell without a terminal, the command prints the plan and exits with nothing applied. There it needs `--yes`, which stands for the owner's approval of the plan.